**Prefill is a matter of position**

Prefill names developer-written `assistant` text that occupies the last slot of `messages` in a Claude Messages API request. The same text earlier in the array is simply conversation history. On Claude 4.5 and earlier models that aren't retired, a prefill sets how the reply opens, for example in a fixed format or without a preamble. Other models return a 400 error.

```python
messages=[
    {"role": "user", "content": "Hello, Claude"},
    {"role": "assistant", "content": "Hello!"},  # not a prefill
    {"role": "user", "content": "Is 7 prime? (A) Yes, (B) No"},
    {"role": "assistant", "content": "The answer is ("},  # prefill
]
```